A pass rate of 63.0% in place of 72.1%, a gap of 9.1 percentage points, was the quality cost of the cheapest setup in Anthropic's 134-task coding benchmark on Claude Managed Agents. In exchange, list-price token cost per attempt was 62% lower, with session runtime left out. No second model was involved: the only change was the effort level of Claude Opus 5.5, moved down from its default of `medium` to `low`. This particular comparison was one that Anthropic added once the runs were complete.